Adding MCP servers one step at a time, through an interactive interface, became an option in an early version of Claude Code, Anthropic's agentic coding tool for the terminal. The user ran the command below to reach that interface.

```bash
claude mcp add
```

This feature was the interactive MCP setup wizard, released in version 0.2.32 and deprecated in 0.2.108.